**To see who attested in Security posture results, I made a Compliance Access Key with just `read:compliance_user_data`, since that's user info. Now the call returns 403. Why?**

That scope alone doesn't grant access to the Compliance API's Security posture endpoint, so a key holding only `read:compliance_user_data` is refused with a 403.

The `attested_by` field, which identifies the person who attested, is filled in two cases:

- The key holds `read:compliance_user_data` together with `read:compliance_org_data`.
- The key holds `read:org_audit`.

A key with `read:compliance_org_data` and nothing else can call the endpoint, but its `attested_by` values are `null`. Even with suitable scopes, `attested_by` is `null` when the person's account is deleted or being deleted, or when the endpoint doesn't return who attested for the organization.